Every night at two, a short-lived cloud function wakes up for a chain of veterinary clinics, collects the previous day's Claude organization events for a usage summary, and exits. It has no database to remember where it stopped, and the team would rather not add one. Running a day twice does no harm.

Of the two ways to consume the Compliance API's Activity Feed, window polling fits. It is the pattern to choose when the pipeline runs on a fixed schedule, stateless workers are preferred, and replaying or overlapping windows is tolerable. The function derives its bounds from the clock and sends them as `created_at.gte` (start) and `created_at.lt` (end), keeping the end at least 1 minute in the past and deduplicating on activity `id`.

The alternative, cursor-driven incremental reads, gives lower latency but needs a durable place to persist a cursor between runs, which this function lacks.